**Reading a response whose type is `"tunnel_token"`**

```json
{"id": "id", "tunnel_token": "tunnel_token", "type": "tunnel_token"}
```

A 200 response from the Claude API with these three fields describes a tunnel's connector token. The `type` field is fixed at `"tunnel_token"`, while `id` and `tunnel_token` are strings, the second being a credential. This shape is the `BetaTunnelToken` object, which comes back from the Tunnels API's Reveal Tunnel Token endpoint, `POST /v1/tunnels/{tunnel_id}/reveal_token`. The endpoint is a research preview that needs `anthropic-beta: mcp-tunnels-2026-06-22` and can change with no deprecation period.